A bike repair shop's Ruby booking system has Claude sort incoming requests by job type. With a free-text field, the developer expects to maintain a lookup table that folds variants like "brakes", "brake repair" and "Brake issue" into one category.

A field with a fixed set of values removes the need for that table. Structured outputs on the Claude API make the response follow a JSON schema, and in the Anthropic Ruby SDK, `Anthropic::EnumOf[:a, :b]` defines an enum field constrained to the values in its brackets. It is used as the type in a class that inherits from `Anthropic::BaseModel`:

```ruby
class Booking < Anthropic::BaseModel
  required :job, Anthropic::EnumOf[:brakes, :gears]
end
```

The symbols `:brakes` and `:gears` are the permitted values for `job`, and the shop lists its own categories the same way. Passing `output_config: { format: Booking }` to `client.messages.create` applies the model to a request.